A developer at an insurance company builds the screening service for the claims team's Claude conversations. An adjuster reports that one message was blocked, and now even "thanks, never mind" gets blocked in the same chat. The developer suspects a stuck cache.

The cause is how Inference hooks work. This Claude Enterprise feature sends governed prompts to the organization's AI security server, an HTTPS service that answers allow or deny before the model runs. Every request carries the whole conversation, so the denied message travels again with each later one. A server that evaluates the full transcript finds the same content and denies those requests as well.

To continue, the adjuster has to take the denied content out of what the app sends next. That includes any file that Claude would read again. The exact steps depend on the app being used.